A false correlation delivered with confidence is worse than no result, and a badly built timeline is what produces one in a root cause investigation, where the timeline is most of the work. This is the reasoning Claude for Manufacturing gives, in the time-alignment reference of its `root-cause-capa` skill, for ranking time alignment as that skill's highest-risk failure mode. Across the entire plugin, it shares the position of highest-risk correctness issue with shift boundaries.